**How much of STAAD.Pro Claude can reach**

Every STAAD.Pro feature that the OpenSTAAD API covers can be interacted with, and latency is minimal, according to what Bentley Systems says about its plugin in the Claude marketplace. The stated reach is therefore defined by that API's coverage. Bentley groups these two points under the key feature "Fast and flexible" of the OpenSTAAD MCP Server.